Customer-owned storage, which puts Sealed Safety Data (encrypted prompts, responses, and model reasoning) in a bucket in your cloud account, usually starts within 10 minutes for a new workspace or one with no bucket. That figure is typical, not promised, and the change can take longer. For Enterprise Frontier Safeguards (EFS, in beta), time your checks from evidence instead: look for the first new object in your bucket, then allow another 10 minutes.